Six uses are named on the Claude marketplace listing of one media plugin. A user can begin with a template or bring their own media, edit and assemble videos, add captions, reframe videos, and preview and export the work. The listing that presents these six tasks, with one sample request for each, belongs to Picsart Media Studio.